A freelance developer inherits a small server that lets an AI agent look up a bakery's orders. Order records are passed around as loose objects, and she wants a standard to hold the code to before handing it back.

The project is an MCP (Model Context Protocol) server built on v1 of the TypeScript SDK, `@modelcontextprotocol/sdk`, so the Node/TypeScript MCP Server Implementation Guide applies. It belongs to the mcp-builder skill in Anthropic's anthropics/skills repository and is meant only for projects that already depend on v1. Its quality checklist asks for two things here: TypeScript interfaces defined for all data structures, and strict TypeScript enabled in tsconfig.json. Strict mode appears twice on the checklist, under TypeScript quality and again under project configuration. The guide's project layout gives the interfaces a home: `src/types.ts`, described as holding "TypeScript type definitions and interfaces".